**What order do things go in? I'd like to switch on risk detection for my agents in self-hosted Claude Managed Agents today and sort out email later.**

Do it the other way around. Email is a one-time setup on the server, and it comes before you turn on risk detection for agents. It has three steps:

1. Add your SMTP server to the settings file.
2. Set the password as `CMA_MAIL__PASSWORD` in the server's environment.
3. Restart the server.

Choose the restart time with care, because a restart fails any check that is running. Afterward, look in the startup log for `risk detection digest email: on`, which confirms that the servers use the settings. Then turn on risk detection. If you don't have self-hosted Claude Managed Agents yet, request access from your Anthropic account team.